**Bash sandboxing in Claude Code**

Bash sandboxing is a Claude Code feature that restricts the shell commands Claude runs. Your operating system applies the limits, and they cover two things: the places where a command can write files, and the network hosts a command can reach. A host is a website or server named by its domain, such as `example.com`. A command that runs under these limits is called a sandboxed command.